A lab manager remembers a promising protein design from an early meeting and can't find it on the final shortlist. She wants to know what happened to it. Dossiers written from the binder-gauntlet template keep that record in section 8, "Candidates set aside." Binder-gauntlet is the skill in Anthropic's life-sciences GitHub repository for designing and checking de novo miniprotein binders. The section is a table with four items for each dropped candidate: the candidate, the check it failed, the number, and what replaced it. Since the dossier is written for a reviewer who did not watch the work, the manager can trace the decision herself. The dossier's Summary also states how many candidates were set aside and the commonest reason.